**Q: We have no simulation for machinability, only a senior engineer's rating. My understanding is that the trade-study-report skill still accepts that, provided it's marked as judgment. Correct?**

Yes. The trade-study-report skill in the Claude for Manufacturing plugin treats a score based on engineering judgment as legitimate input, and it tells Claude to say explicitly that the score is judgment. The condition matters: according to the skill, such a score stops being legitimate the moment it is presented as though it came from analysis. In the matrix, the cell carries the basis label `judgment`, defined as a person's rating. The skill's own example of such a cell is "Machinability 3 of 5, J. Okafor."